A Member of the Model Context Protocol (MCP) project who has passed the 6+ months listed for Maintainer is not owed the role, since promotion is discretionary and can take more time. Moving up sooner than a listed period is ruled out unless there is explicit Core Maintainer approval and the rationale is documented. This arrangement guards against rapid privilege escalation, and it is why SEP-2148, "MCP Contributor Ladder" (created 2026-01-15), treats its role timelines as minimum contribution periods.